**Reviewing firewall requests for Claude Desktop on 3P. Why are `storage.googleapis.com` and `assets-proxy.anthropic.com` on the list for the claude.ai import?**

Each has a specific job in Import from claude.ai, the feature of Claude Desktop on third-party (3P) that's enabled by `claudeAiImport` with `enabled` set to `true`. The export that a user fetches is downloaded from `storage.googleapis.com`. The scripts of the claude.ai sign-in and approval pages come from `assets-proxy.anthropic.com`.

Import uses both only while a user is signing in to claude.ai and fetching an export in the import wizard, and uses neither for an export file that's already downloaded. They're two of several hosts that the import needs, and the in-app **Egress** list can leave them out.